**Scope of the Auto and Manual setting in Claude Science**

The permission setting in Claude Science, set to either **Auto** or **Manual** in the message box, applies to the whole conversation. It is not fixed once chosen, because you can change it at any time. Auto lets Claude keep working without asking about each step, with automated safety checks before most actions, and Manual has Claude ask before using new tools or opening new sites. Claude Science adds plugins and interactive viewers to Claude.